https://github.com/anthropics/anthropic-sdk-csharp is the address of the Anthropic C# SDK's GitHub repository. The owner segment of the URL is `anthropics`, with a final "s", and the repository name is `anthropic-sdk-csharp`. The SDK it belongs to provides access to the Claude API from applications written in C#, requires .NET Standard 2.0 or later, and is installed from NuGet as `Anthropic`.